Picture a freelancer building a client-invoicing app on NextAuth.js v4. She wants users to log in with their Claude accounts, and she has overridden the library's token request with a function of her own. During review, a colleague asks where the returned token's signature gets verified, and she answers that NextAuth handles it.

In this setup it doesn't. For Sign in with Claude (in beta), NextAuth.js v4 skips the checks in Steps 2 and 4 of the flow once its token request is replaced. Her own code must therefore cover both:

- **Step 2:** check `state` and `iss` on the callback that `auth.claude.com` sends through the browser.
- **Step 4:** validate the ID token that the token request returns, signature included.

Only after both pass should the invoicing app go on to Step 5, where it creates or links the account.